Last spring, Helen's company bought a competitor. This autumn it is selling a division, and as general counsel she wants to know whether the tool her team used for the purchase assumes that they are always the buyer.

It makes no such assumption. The M&A module of Anthropic's Corporate Counsel Plugin (corporate-legal, in the claude-for-legal repository) supports both buy-side work, done for the acquirer, and sell-side work, done for the seller.

The side is captured in the practice profile, the configuration file at `~/.claude/plugins/config/claude-for-legal/corporate-legal/CLAUDE.md`. The profile records which side applies to the deal, and the skills adjust their posture accordingly. The M&A module also has its own per-deal setup command:

```
/corporate-legal:cold-start-interview --new-deal
```

For the divestiture, what matters is that Helen's profile shows sell-side, since the skills take their posture from it.